`--workspace-id` on `ant auth login`, combined with a new profile name, yields a credential for a workspace that a Terraform configuration has just created with Anthropic's beta provider:

```sh
ant auth login --profile <new name> --workspace-id <id>
```

The configuration that manages Managed Agents resources in the workspace can run with it. The alternative is a federation rule that the workspace-creating configuration makes for that workspace. In that case the same configuration must also add the rule's service account to the workspace with `anthropic_workspace_service_account`.